**Deciding what stays on the large model**

Planning, checking and synthesis are where a large model's tokens go in a two-tier research team on Claude Managed Agents (beta), while a small model does the bulk reading. A copy of the lead runs on the lead's model, `claude-opus-5-6`, so the lead is told to spawn one only when a sub-analysis requires its full capability. It is also told not to hand off verification or the final write-up. Those instructions live in the `system` prompt of "Research lead", and its `description` notes that a copy can own one large sub-analysis.